Two very different jobs run through Gustavo's logistics backend. One tags incoming shipment notes and should finish quickly. The other untangles a week of conflicting delivery schedules and deserves careful work. He has been adding "be brief" or "think very hard" to his prompts to steer the difference.

The Claude Messages API (`POST /v1/messages`) has a parameter for this purpose, the optional `output_config.effort`. It sets how much effort the model should put into its response, and its valid values are `low`, `medium`, `high`, `xhigh` and `max`. Higher effort levels may result in more thorough analysis, but they take longer. For tagging, Gustavo picks the bottom of the range:

```json
{"output_config": {"effort": "low"}}
```

For the schedule analysis, he accepts the longer wait:

```json
{"output_config": {"effort": "xhigh"}}
```